Fast mode for Opus 5.5 is one of two levers on the Claude API for making output arrive faster once it has started, a rate measured as output tokens per second (OTPS). The other is moving jobs that need little reasoning to a smaller model. That switch helps only if it doesn't lead the model to write more, because a model that writes faster can still finish later when it has more to write. Settings like fast mode can change between model generations.